Connection and thread pools carry over when a C# program temporarily adjusts its Claude API client settings in the Anthropic C# SDK. The adjusted options can be constructed with the language's `with` expression, as in this change of base URL:

```csharp
var message = await client
    .WithOptions(options =>
        options with { BaseUrl = "https://example.com" }
    )
    .Messages.Create(parameters);
```

Every client and every service in the SDK exposes the method that makes this possible, `WithOptions`.